A prompt cache read is not charged at one rate across Claude models. On Claude Opus 5 it costs 10% of the base input price, whereas the share is 5% on Claude Opus 5.6 and 2.5% on Claude Fable 5.2. Comparing caching rates like these, or confirming the discount on Batch API requests, calls for the complete list of prices. That list is published on the Pricing page at https://platform.claude.com/docs/en/about-claude/pricing.